Noor used to confirm that her proxy was up by checking that its port accepted a connection. That says nothing about whether the machines running Claude Code sessions trust its certificate.

For self-hosted runners behind the self-hosted Agent Proxy (public beta), the egress check script, `egress-check.sh`, tests both at once. Run on a throwaway runner, it connects with `openssl s_client` to the proxy's address and port, which are set in `PROXY_HOST` and `PROXY_PORT`:

```bash
case "$PROXY_HOST" in *[!0-9.]*) verify=-verify_hostname ;; *) verify=-verify_ip ;; esac
if timeout 10 openssl s_client -connect "$PROXY_HOST:$PROXY_PORT" "$verify" "$PROXY_HOST" \
  -verify_return_error -brief </dev/null >/dev/null 2>&1
then result PASS 'proxy answers with a trusted certificate'; else result FAIL 'proxy check failed'; fi
```

The command uses `-verify_return_error`, with `-verify_hostname` for a host name or `-verify_ip` for an IP address. Noor looks for `PASS proxy answers with a trusted certificate`.